**Q: My team just started using @claude and someone mentioned "claude-tag-plugins." What is that, and do we have to take the whole thing?**

The GitHub repository `anthropics/claude-tag-plugins` is a collection of plugins for @claude, also called Claude Tag. The plugins connect the agent to common SaaS services such as Jira, Datadog, Notion and Salesforce. You don't have to take all of them. Every service is packaged as its own separate plugin, so a workspace can connect exactly the services it uses and leave out the rest. A team that works only in Jira and Datadog, for example, would install those two plugins and skip the others.